A seismology lab wants an assistant that runs shell commands and edits files in its own workspace while streaming progress back to a small internal tool. That tool sends raw HTTP, so its author needs to know what to switch on for each step.

Claude Managed Agents fits: it provisions a container per session where the agent's tools execute, while the agent loop runs on Anthropic's orchestration layer. The product is in beta, and a single header enables Agents, Environments, Sessions, Events, Session Resources and Session Threads:

```
anthropic-beta: managed-agents-2026-04-01
```

The author sends it on `POST /v1/agents` once to create the agent, the persisted config holding the model, system prompt and tools. The same value goes on `POST /v1/sessions` for every run. Memory store endpoints are different: they take `agent-memory-2026-07-22` instead, and sending both headers to them returns a 400.